**Q: I'm looking at extending Claude for Manufacturing. Where is the layout of the consolidated dataset defined, and how freely can it be changed?**

The tabs, columns and required fields of the dataset that the `data-consolidate` skill produces are fixed by one contract file in the plugin, `shared/contracts/consolidated-dataset.md`. The skill refers to it by the relative path `../../shared/contracts/consolidated-dataset.md`.

It is not meant to be changed freely. That schema is the Claude for Manufacturing plugin's stable interface, and `custom-connector` maps new systems onto it. For that reason it changes deliberately and with a version bump, never incidentally. A system that the plugin does not yet read is brought in by mapping its data onto the existing tabs and columns through `custom-connector`.